A freelance developer remembers handing longer jobs to an AI helper and returning to find it had wandered off course. He asks whether that was his prompting or a limit others ran into as well.

Cognition met the same ceiling while building Devin, its AI software engineer. Silas Alberti, the company's SVP of Research, described the period before Claude Fable 5 this way: "Before Fable, you could delegate agents that could stay on-task for a couple of minutes, maybe an hour." After that, sessions drifted. Juggling options was a weak spot too: an earlier model given five ideas to weigh at once would lose track and get confused. In the claude.com article of July 10, 2026 that quotes him, this was the limit that remained despite prior progress: how long an agent could run before losing the thread.